`--on-work` is a flag of `ant beta:worker poll`, the `ant` CLI command that claims work items for a self-hosted Claude Managed Agents environment (beta). The flag names a script, and the poller calls that script for each claimed work item instead of running tools in process. Input reaches the script in two ways: session details arrive as environment variables, and the work item arrives as JSON on standard input.

```bash
ant beta:worker poll --on-work ./handle-work.sh
```